**Writing a `checkout` hook for a Claude Code self-hosted runner. How does it know what to clone, which revision, and where?**

The runner sets three environment variables for the `checkout` lifecycle hook, the script that replaces its built-in clone and fetch:

* `CLAUDE_RUNNER_REPO_URL`: the repository URL to clone, after any `--git-host-rewrite` and `--git-ssh-rewrite` have been applied.
* `CLAUDE_RUNNER_REPO_REF`: the revision as the session requested it. It can be a branch, tag, commit SHA, or full reference name such as `refs/heads/<branch>` or `refs/pull/<number>/head`. An empty value means the repository's default branch.
* `CLAUDE_RUNNER_CHECKOUT_PATH`: the absolute path where the working tree must be left.

Don't assume the ref is a branch name, and handle the empty case. Self-hosted environments are in public beta on Team and Enterprise plans.